A team that has just copied the client ID of its new OAuth app from the Claude Console still can't sign anyone in. It needs code that sends people to Claude and signs them in, placed either in the product itself (an app or website) or in a connector, whose flow extends the app and website steps. A trial with test users comes after that, and publishing for review comes last. Writing, testing, and publishing in that order finishes the setup of Sign in with Claude, which is in beta.